**Hosting many skill files without hitting the 15-second limit**

Over HTTP/1.1, a browser keeps about six connections open to one host, yet the Claude Office add-ins request as many as 20 skill files at once. The remaining downloads wait in line, and that wait is charged against the 15 seconds each download is allowed. HTTP/2 is the recommended way to serve a long list. The host also needs HTTPS, no redirects, and CORS for `https://pivot.claude.ai`. These rules govern every skill `url` in the `skills` array that a bootstrap endpoint returns to Claude for M365 on third-party platform deployments.